To compare two models for a spreadsheet-formula helper, Tomás sends the same 200 questions through the Claude API to Claude Sonnet 5.5 and to Claude Sonnet 5.6, changing nothing but the model. He plans to chart speed and spend side by side.

His test has a hidden second variable. Effort is the control for thinking depth, latency, and cost, and under adaptive thinking it steers how much the model chooses to think. When a request leaves it unset on the Claude API, Claude Sonnet 5.5 uses `high` and Claude Sonnet 5.6 uses `medium`. The two runs therefore differ in effort level as well as in model. For a like-for-like chart, Tomás should set the effort parameter explicitly to the same level on both models, and then pick a level that suits this workload.